# Acceptance tests for an integration that targets self-hosted Claude Managed Agents 0.20.0

An integration written against release 0.18.0 of self-hosted Claude Managed Agents can pass its old tests and still fail on 0.20.0. These four tests target behavior that the newer release changed.

**Test A: large event batches.**
Given 130 events queued for one session, the client sends three requests of 50, 50 and 30 events. Release 0.20.0 set a maximum of 50 events per request, and a larger batch returns a `400` error.

**Test B: a duplicate approval.**
Given a tool call that is already closed, the client sends an approval for it again and then carries on without blocking. The test fails if the client waits for `session.status_idle`, because a repeated answer might produce no idle event. Repeat the test with a denial and with a tool result.

**Test C: where a URL appears.**
Given an agent whose system prompt names a page to read, the client delivers that URL in a user message. Since 0.20.0, `web_fetch` fetches only URLs that come from certain sources, and a system prompt is an example of a place that doesn't qualify. Keep this test's fetch count small, because 0.20.0 also added one extra model request to every `web_fetch` call, and your inference provider bills for it.

**Test D: the lookup script.**
Given a support script that calls `find-message` through the old admin CLI, the test checks that the script now invokes `cma-server-admin` from the 0.20.0 archive. The old command began to fail with this release.